**Questions and answers about Substrate Claim Status for Claude**

*What is Substrate Claim Status?*
It is a plugin in the Claude marketplace whose tagline reads "Check healthcare claim status in Claude." A user who has it can look up where a healthcare claim stands while staying inside Claude.

*Is an account needed?*
Yes. The listing states that a Substrate account is required.

*Which tools does the plugin provide?*
There are two tools, the named functions that the plugin makes available in Claude:

- `claim_status`
- `claim_status_get`

The two names share the stem `claim_status`, and the second adds the suffix `_get`.

*Who decides which payer receives an inquiry?*
According to the listing, Substrate does. It routes each inquiry to the appropriate payer, the party responsible for paying that claim.

*Does an inquiry ever need more information?*
Sometimes. The listing says Substrate "requests payer-specific matching information when needed." The details asked for are specific to the payer involved, and they are requested only in the cases that call for them.

*What comes back, and for whom?*
In the listing's words, Substrate "returns concise normalized results for authorized revenue-cycle teams." A revenue-cycle team is the group that handles billing and payment collection for healthcare services, and the listing limits the intended audience to teams that are authorized.